**We already use the MCP Go SDK to connect to local servers. Will Anthropic's MCP helpers work with it, or do they bring their own MCP implementation?**

They build on it. Anthropic's client-side MCP helpers for Go live in the `mcp` subpackage of the Anthropic Go SDK, and that subpackage is built on the MCP Go SDK (`github.com/modelcontextprotocol/go-sdk`). Fetch it with:

```bash
go get github.com/anthropics/anthropic-sdk-go/v2/mcp
```

You keep managing the Model Context Protocol connection yourself, and the subpackage converts what the server gives you into Claude API types. For example, `mcp.NewBetaTools(tools, session)` converts MCP tools, and `mcp.ToMessage(message)` converts an MCP prompt message.